Before writing any code, a freelance C++ developer hired by a language school wants the full list of ways his Linux app can be cleared to enter lessons that outside tutors host on their own Zoom accounts.

Three are listed in the Meeting SDK Linux reference of the partner-built Zoom plugin (anthropics/knowledge-work-plugins): the App Privilege Token (OBF), recommended for bots; the ZAK Token, short for Zoom Access Key; and the On Behalf Token, meant for specific use cases. He needs one because, according to that reference, apps joining meetings outside their account must be authorized beginning March 2, 2026. The `JoinParam4WithoutLogin` structure has fields with matching names:

```cpp
struct JoinParam4WithoutLogin {
    // other fields omitted
    const zchar_t* userZAK;             // Zoom Access Key
    const zchar_t* app_privilege_token; // App privilege token (for raw data)
    const zchar_t* onBehalfToken;       // On behalf token
};
```